Some workouts logged by a fitness-coaching agent carried over to the next week and some vanished. The developer noticed that the missing notes lined up with runs she had force-terminated on her own servers.

How a session ends decides what is saved when Claude Managed Agents memory stores run in a self-hosted environment. There `EnvironmentWorker`, the Python, TypeScript or Go SDK worker, keeps a local working copy and treats three cases differently. At a normal session end it performs a final sync, flushes pending uploads for up to 30 s, and removes the store directories. When cancelled mid-session, it skips the final sync but still uploads changed files and removes the directories. When killed, it runs no teardown at all, so nothing more is uploaded and the directories stay behind.

Her fix is to stop early runs through cancellation, wired to SIGTERM, so the changed workout files still upload.